**I want to log Claude's parsed result as a JSON line from my Java app. What does `create` hand back, and how do I get from there to a string?**

With structured outputs, calling `client.messages().create(params)` on a `StructuredMessageCreateParams<T>` returns a `StructuredMessage<T>`, where `T` is the class you passed to `outputConfig()`. Stream its content blocks to reach the parsed object, then serialize that object with `ObjectMapper`:

```java
StructuredMessage<ContactInfo> response = client.messages().create(params);
ContactInfo contact = response.content().stream()
    .flatMap(block -> block.text().stream())
    .findFirst().orElseThrow().text();
IO.println(new ObjectMapper().writeValueAsString(contact));
```

In the Claude Java SDK, the last `.text()` in that chain gives you a `ContactInfo` instance, already parsed. For a `ContactInfo` class with `name`, `email`, `plan_interest` and `demo_requested` fields, the logged line looks like this:

```json
{"name":"John Smith","email":"john@example.com","plan_interest":"Enterprise","demo_requested":true}
```